Importing earlier tasks and Code sessions into Claude Desktop on third-party (3P) leaves the originals in place. A user who points the app at a backup folder, for example, still has those sessions in the backup afterward. The reason is that sessions are copied rather than moved by the **Claude & Code** step of the import wizard.